**CARTO's query and data tools**

CARTO's Claude marketplace listing includes six tools for queries and data. Two of them are query tools, `execute_query` and `execute_async_query`. The remaining four are `explore_data`, `import_data`, `export_data` and `export_activity_data`. According to CARTO, queries run in the customer's connected data warehouse or lakehouse, such as BigQuery, Snowflake, Databricks, Amazon Redshift, Oracle or PostgreSQL.